Reading the logs of her test agent, a QA engineer named Mei notices something odd. In one turn the model asked to open a page, click a button and take a screenshot, and it also called her own ticket-lookup tool. The page was blocked, the click and screenshot never happened, yet the ticket lookup went through.

This is how the tool runner in the Anthropic TypeScript SDK (`beta.messages.toolRunner()`) treats the beta browser toolset, `browser_toolset_20260801`. It runs a turn's browser actions in order and stops at the first one that fails or is refused. In Mei's case her `urlPolicy` refused the `navigate` call, so the later `left_click` and `screenshot` in that turn were not run.

The stop applies only to browser actions. Other tools requested in the same turn still run, which is why her ticket lookup completed normally.